`denyWrite` in Anthropic Sandbox Runtime (srt) overrides `allowWrite`, and on Linux and Windows it does so even when the deny entry sits at or above the allow entry. With the settings below, `/work` ends up read-only rather than writable. If debug logging is switched on through `SRT_DEBUG`, a warning names both paths.

```
allowWrite: ["/", "/work"]
denyWrite: ["/"]
```